Relationships among connected items are best plotted as a network graph, and a chord diagram is the other option. A process or flow suits a Sankey diagram, while sequential stages can use a funnel chart. For patterns across geography the first choice is a choropleth map, followed by bubble maps and hex maps. Anthropic's data-visualization skill, part of the Data Analyst plugin in the anthropics/knowledge-work-plugins repository on GitHub, sets out these three recommendations in its chart selection guide.